The code execution tool is a requirement for Agent Skills on the Claude Messages API. Skills, which are folders of instructions, scripts, and resources that extend Claude, run inside the code execution environment, so any request that names a Skill also lists the tool in its `tools` array. Model choice follows from the same dependency: pick a model that appears in the code execution tool's API support section. A Python SDK request declares the tool this way:

```python
tools=[{"type": "code_execution_20250825", "name": "code_execution"}]
```